Setting `multiagent` on a Claude Managed Agents (beta) agent makes that agent unavailable as a worker for other agents. It can't appear on another agent's roster, which is the set of agents a coordinator delegates to, and it can't be listed in another agent's `workflows.predefined_agents`, the agents that a dynamic workflow run can use. The restriction applies to either type of `multiagent` block, `multiagent_20261001` included.